**Declaring the format of base64 data as PDF**

A file sent to Claude as a base64 string is accompanied by a value that names its format. A PNG image is declared as `"image/png"`, while a PDF is declared as `"application/pdf"`. Anyone converting Claude API image code to handle PDFs swaps the first value for the second. The field that holds it is `media_type`, located in the `source` object of the `"document"` content block, next to `type` and `data`. In Python the line reads:

```python
"media_type": "application/pdf",
```